Whether a session attaches memory stores decides what its container may run at startup on a Claude Managed Agents self-hosted environment. When an orchestrator launches a fresh container for a claimed work item and the session has stores attached, the entrypoint has to be the SDK worker's single-item method, `EnvironmentWorker(...).handle_item()` in Python. A session without memory stores can use that same method or take the `ant` CLI route, with this command as the entrypoint:

```bash
ant beta:worker run
```